**`rejectUnsupportedCredentials` in the Anthropic TypeScript SDK**

`rejectUnsupportedCredentials`, from `src/internal/utils/values.ts` in anthropics/anthropic-sdk-typescript, is what the constructor of a platform client starts with. Platform clients are those in `packages/{aws,bedrock,foundry,google-cloud,vertex}-sdk`. The constructor names the first-party credential options that the client accepts, and the client rejects any that it doesn't authenticate with. A new option is thus rejected until the client opts in. `withOptions` is covered too, because the base `withOptions` runs the constructor again.